**Once I've used up my Claude API rate limit, how long until the counter goes back to zero?**

There is no moment at which a counter resets. The Claude API does its rate limiting with the token bucket algorithm, in which capacity flows back continuously instead of being restored at fixed intervals. After heavy use, a little capacity returns shortly, more returns as time passes, and the refill stops at your organization's maximum limit. Two things follow for your client. It can resume gradually without waiting for a clock boundary, and it can't bank capacity beyond the maximum by staying idle for a long stretch.